After reading about a property data service that works inside Claude, an independent appraiser wants to start using it and asks whom he has to talk to first. The service is Cotality's MCP server, which offers property data and analytics and is listed in the Claude marketplace.

Cotality's listing answers in one sentence: "Contact support or Sales team for access." It names two routes, Cotality's support team and Cotality's sales team, and either is offered as the way to get access. The page also shows an "Add to Claude" button, but the instruction about access points to Cotality's own teams. The appraiser's next step is to write to Cotality support or sales and ask for access to the MCP server.